**Losing an agent's geo pin by overriding its model**

Swapping the model for one session in the Claude Managed Agents beta can drop the inference geography pinned on the agent. This happens when the session's `agent_with_overrides` object contains a `model` override that says nothing about geography, as here:

```json
{
  "agent": {
    "type": "agent_with_overrides",
    "id": "agent_abc123",
    "model": { "id": "claude-opus-5-6" }
  },
  "environment_id": "env_abc123"
}
```

The pin is cleared for this session. A session that should keep the pin, or use a different one, includes `inference_geo` in the override's `model` object, and that value is honored.